A pharmacy wholesaler's infrastructure team keeps its configuration in scripts and wants two more things under that control: the logins Claude uses for outside services, and the list of sites it may or may not reach. The company is on Claude Enterprise and uses Claude Tag.

The Claude Tag API covers both. On December 22, 2026, it gained endpoints that manage a Claude Tag Bundle's service credentials and its allowed or blocked domains. They launched in beta for Claude Enterprise organizations, and requests require the `experimental-claude-tag-2026-10-21` beta header.

The team may already hold a suitable key: existing Enterprise Admin API keys with the `write:claude_tag` scope can make these changes. It follows that every key carrying that scope can alter credentials and domains, so the team should review who holds one while wiring up the scripts.